Encryption rules are the same for all three kinds of review file that Anthropic writes to a Claude Platform customer's Enterprise Frontier Safeguards (EFS) S3 bucket: the request asks for `aws:kms` and names the stack's key ARN. A session whose job label, or source identity, is `anthropic-efs-review-removal` gets none of these writes. The difference is `If-None-Match`, mandatory for summaries and notices and not required under `review-cases/*`. Cases fall under the statement `ReviewWritesCasesNamingTheKey`, and the stricter rule belongs to `ReviewCreatesSummariesAndNotices`.